A freelance developer is writing a small admin tool for a client who wants to view and adjust per-workspace caps on the Claude API. Before drafting her data models, she wants to know which named definitions she should mirror. The Claude API's beta workspace rate limits reference defines three of them. Two are objects, `BetaWorkspaceRateLimitValue` and `BetaWorkspaceRateLimitUpdateValue`. The third, `BetaWorkspaceRateLimitType`, is the rate limiter type, with nine possible values such as `"input_tokens_per_minute"`.

The two object names differ only by the word `Update`, so she takes care to keep them as separate definitions in her code. They sit in the same reference as the two beta endpoints her tool will call:

```
GET /v1/organizations/workspaces/{workspace_id}/rate_limits
POST /v1/organizations/workspaces/{workspace_id}/rate_limits/{rate_limit_id}
```